**Wrapping or forwarding every browser tool call**

A browser driver in the Anthropic Python SDK can send all calls of `browser_toolset_20260801` (on `client.beta.messages`) to a remote browser, or surround each one with its own code, by overriding one method: `execute(context, name, input)`. Forwarding omits `super()`, while wrapping calls `super().execute(...)`. Two cautions apply. The URL policy, file policy and `confirm` have already run, so modified input goes unchecked. Also, the override makes every tool count as served, so any default-on tool your backend lacks must be disabled through `configs`.

```py
class RemoteBrowser(BetaAbstractBrowserToolset20260801):
    def execute(self, context, name, input):
        return self.remote.call(name, input)  # self.remote is your own client
    # _browser_state is still required

browser = RemoteBrowser(configs={"zoom": {"enabled": False}})
```